Finding a plugin for Claude Cowork can happen in two ways. A user can wait for a suggestion, since Claude may propose a plugin (a pre-built toolkit for a role or workflow) on noticing that the current request would benefit. A user who prefers to look at what is available can instead browse the Claude Cowork plugin marketplace.